# Glossary for EFS customer-owned storage on Google Cloud Storage

These terms appear when a workspace under Enterprise Frontier Safeguards (EFS, in beta) starts using a bucket in your own cloud account.

**Customer-managed key.** A key that you attach to the workspace. Attaching it is permanent, and it should not be the bucket's own key.

**Data retention page.** The Claude Console page where you choose a workspace's bucket. Select the **Enterprise Frontier Safeguards** card, pick the bucket under **Sealed Safety Data storage**, and save.

**External Storage.** The Admin API's record of your bucket, as opposed to the bucket itself. Attach requests name it in `external_storage_id`. If the bucket hasn't been activated, or the ID names no External Storage in your organization, the attach fails with `storage_not_attachable`. Activate the bucket or correct the ID and resend, and contact your Anthropic account team if the `message` gives a different reason.

**Safety Case and Transcript storage.** The Console setting for Transcripts and Safety Cases, which your team can read because they aren't sealed. Its API field is `inference_data_privacy.transcripts_storage`, and it can point at the same bucket as Sealed Safety Data. On Claude Models on Google Cloud (Anthropic managed), a save with no bucket here fails. If the setting isn't on the page, contact your account team before you save.

**Sealed Safety Data storage.** The Console name for `inference_data_privacy.safeguards_storage`.

**User profile match.** The bucket and the workspace need the same user profile, or neither may have one. Otherwise the attach returns `storage_profile_mismatch`, and its `message` tells you what to do.